For one hour on November 12, 2026, starting at 10:00 AM PT, Anthropic scheduled a technical session on the cost and value of running Claude in Microsoft Foundry. Two Microsoft speakers were listed: Aurora Santiago-Moore, Director of Worldwide Business Strategy, Azure Digital & Application Innovation, and Alex Vieira, Applied AI Global Black Belt. Amanda Wong of Applied AI was the speaker from Anthropic. The webinar was titled "Claude in Microsoft Foundry: control the cost, prove the value."